**Code review: an `inferenceIdpOidc` object for Claude Code**

A teammate proposed this block for `managed-settings.json`. It configures `inferenceIdpOidc`, which lets developers on Claude Code v2.1.347 or later sign in to the LLM gateway with company accounts.

```json
{
  "inferenceIdpOidc": {
    "clientId": "YOUR_CLIENT_ID",
    "authorizationUrl": "https://idp.example.com/authorize",
    "bearerTokenType": "access_token",
    "redirectHost": "0.0.0.0",
    "redirectPort": "8400"
  }
}
```

**Endpoints.** The required `clientId` is present, but `issuer` is missing. Skipping the issuer URL is allowed only when `authorizationUrl` and `tokenUrl` are both set, so add the token endpoint or the issuer.

**Token type.** The value `"access_token"` sends a token whose audience is the gateway, whereas the default `"id_token"` has the client ID as its audience. Choosing the access token makes `scopes` required, as a space-separated string, so the default of `openid profile email offline_access` cannot stand in here. Because `appendOfflineAccess` defaults to `true`, `offline_access` gets added to the scopes you list.

**Resource.** To state which gateway the access token is for, add the string `resource`, which travels as an RFC 8707 resource indicator.

**Redirect address.** `redirectHost` takes `"127.0.0.1"` (the default) or `"localhost"`, and `"0.0.0.0"` is neither. `redirectPort` is a number, so drop the quotes, or remove the field and let Claude Code pick a free port for each sign-in.

The revised block follows:

```json
{
  "inferenceIdpOidc": {
    "clientId": "YOUR_CLIENT_ID",
    "authorizationUrl": "https://idp.example.com/authorize",
    "tokenUrl": "https://idp.example.com/token",
    "bearerTokenType": "access_token",
    "scopes": "YOUR_GATEWAY_SCOPE",
    "resource": "YOUR_GATEWAY_RESOURCE",
    "redirectHost": "localhost",
    "redirectPort": 8400
  }
}
```